An IT director at a manufacturer is writing the risk section of a proposal to deploy AI agents. He has room for three obstacles and wants them to be the ones other companies report most often.

The 2026 State of AI Agents Report asked organizations which challenges they had encountered so far, or anticipated encountering, in deploying AI agents. Integration with existing systems came first, cited by 46% of respondents. Cost of implementation followed at 43%, and data access or data quality at 42%. Integration was cited at nearly the same rate by every size of company: 44% of startups and small and mid-sized businesses, 46% of mid-market companies and 46% of enterprises. He should note in the proposal that the question combines problems already met with problems expected. The report calls these barriers predictable and addressable.